`allowedMcpServers` combined with `allowManagedMcpServersOnly` forms a managed MCP allowlist in Claude Code, and it is enforced at two points. A server defined in a `.mcp.json` file loads only when it matches the list, and the `claude mcp add` command refuses a server that doesn't match. Built-in servers are outside its reach: Claude in Chrome and others that ship inside Claude Code skip the allowlist. An admin blocks one of those with an entry in `deniedMcpServers`.